A vending-machine operator's Go service reads events from a Claude Managed Agents (beta) session to plan restocking routes. One `switch` looks for the agent's replies, and a small struct remembers which kind of event arrived. Both stop compiling on Go SDK v2 (Claude API version 2026-10-21), where one-value enum types and their constants are removed.

For the response check, use the string:

```go
// Before
switch event.Type {
case string(anthropic.BetaManagedAgentsAgentMessageEventTypeAgentMessage):
}

// After
switch event.Type {
case "agent.message":
}
```

For the struct, change the declaration. Any variable, field or parameter that named a removed enum type takes the new type of the SDK's field, which comes from the `shared/constant` package, such as `constant.AgentMessage`. When the service needs the value of that type, `constant.ValueOf[constant.AgentMessage]()` returns it.